**Q: Does the Anthropic Go SDK cover organization external storage? I need to create an entry and list the existing ones.**

It does, through the beta service `client.Beta.Organization.ExternalStorage`. The service has six methods: `New`, `List`, `Get`, `Update`, `Delete` and `Activate`.

For creation, `New` takes `anthropic.BetaOrganizationExternalStorageNewParams`, sends POST /v1/organizations/external_storage, and returns `*anthropic.BetaExternalStorage`. For listing, `List` sends GET to the same path and returns `*pagination.PageCursor[anthropic.BetaExternalStorage]`.

```go
// newParams is an anthropic.BetaOrganizationExternalStorageNewParams
storage, err := client.Beta.Organization.ExternalStorage.New(ctx, newParams)

// listParams is an anthropic.BetaOrganizationExternalStorageListParams
page, err := client.Beta.Organization.ExternalStorage.List(ctx, listParams)
```

The other four methods work on a single entry, and each takes that entry's ID as a string named `externalStorageID`.